Log triage for an on-call tool turned out harder than expected. In the team's Claude API cost search, the top model tier in the grid failed at low effort and passed only at settings that cost nearly as much as the pricier tier the team had set aside as implausible.

Both conditions of the extension trigger are now met: the top row's low-effort cell failed, and the row's passing cells price near the above-grid extension tier. The model × effort walk therefore probes that extension tier's low-effort cell before stopping. This probe is the only recovery path for a tier that the cost-plausibility screen excluded by mistake. Its cost is projected effort-matched: the tier's token prices multiplied by a token profile measured at low effort, because a profile from a higher effort level would overstate the cost.